**Q: Signed in via the `ant` CLI. Do I now copy some token into my Python client constructor?**

No copying is needed. Once `ant auth login` has completed, the Claude SDK finds your signed-in credentials on its own, and so does the `ant` CLI. In Python, the client can be created with no arguments:

```python
from anthropic import Anthropic

client = Anthropic()
```

There's one exception. The automatic use of your sign-in holds only while the `ANTHROPIC_API_KEY` environment variable isn't set. If you want your Claude Managed Agents (beta) code to run under the CLI sign-in, check that your shell doesn't already have that variable defined.